The "How we Claude Code" workshop, held as part of Code w/ Claude 2026 San Francisco, was built around a hands-on setup exercise. Attendees were to configure a real repo (a code repository) in the same way Anthropic does internally. That configuration covered four things: project context files, custom commands, hooks, and subagents. Its stated aim was to let participants see how Anthropic engineers actually use Claude Code day to day.